# Stop-or-continue rules for turning on Enterprise Frontier Safeguards

Several screens in the Claude Console can differ from what you expect while you turn on Enterprise Frontier Safeguards (EFS, in beta) for a workspace on Claude Models on Google Cloud (Anthropic managed). Each rule below says whether to halt or carry on.

| What you see | Ruling | What to do |
| --- | --- | --- |
| The **Enterprise Frontier Safeguards** card isn't selectable during workspace creation, and the organization has Legacy Zero Data Retention (ZDR) | Stop | Leave the workspace uncreated. Check whether the bucket passed **Test setup**, and contact the Anthropic account team if it did. |
| The card isn't selectable during creation, and there is no Legacy ZDR arrangement | Continue | Create the workspace and move to the Data retention page. |
| The card isn't selectable on the Data retention page | Stop | Look at the **Test setup** result. A bucket that passed means a message to the account team. |
| **Safety Case and Transcript storage** isn't shown | Stop | Reach the account team before saving. |
| The Console refuses your bucket | Stop | Talk to the account team before connecting a different bucket. |
| Your bucket is selected under **Sealed Safety Data storage** only | Fix, then continue | Select the same bucket under **Safety Case and Transcript storage**, since the save fails without one. |

Look closely at that last row before saving. Once a bucket is saved under **Safety Case and Transcript storage**, the setting can't be cleared for as long as the workspace is on EFS.

One rule applies on every row: the new workspace gets no requests yet. Sending begins at the setup-check stage, after the card, the storage and any key have been selected and saved.